**Can I tell an MCP client who a piece of prompt content is meant for, or how important it is? And does that work only for text?**

Yes, you can, and it is not limited to text. The Model Context Protocol (MCP) specification version 2026-07-28 provides annotations for this. Annotations carry metadata about audience, priority and modification times. Every content type that a prompt message can hold supports them: text, image, audio, resource links and embedded resources. They are optional, so your server can attach them to the content that benefits from that metadata and leave them off other content in the same prompt.